**Our script reads `created_organization_id` from `platform_organization_created` events. That's still the right field for the new org, isn't it?**

That field is deprecated. In the Claude API compliance feed (`GET /v1/compliance/activities`), `platform_organization_created` records an owner creating a Claude Console organization under the same parent organization. `created_organization_id` holds an ID such as "org_01HX...", but the replacement is `created_organization_uuid`, the UUID of the Console organization that was created.

Take care when switching, though. `created_organization_uuid` is optional and can be null, and events recorded before the field existed don't have it set. If your script processes older history, it has to handle records with no UUID, where `created_organization_id` is the field that names the created organization.